**How to spend a first 10 minutes in Claude Cowork**

Claude Cowork is a workspace in the Claude desktop app where a user describes an outcome, steps away and returns to finished work. Austin Lau, growth marketing lead at Anthropic, gave newcomers five steps in his June 3, 2026 article "Best practices for getting started with Claude Cowork".

1. **Open the workspace.** Launch the Claude desktop app and switch to the Claude Cowork tab.
2. **Give Claude something to work with.** There are three ways to supply material: drop in a few files, point Claude at a folder on the computer, or connect an app that you use frequently, such as Slack, Gmail, Notion or a CRM.
3. **Tell Claude the outcome you want.** Describe the deliverable that should exist at the end, and add whatever context is necessary to produce it.
4. **Start with a real task you know well.** Lau's reasoning is that familiar work shows immediately where Claude is strong and where it needs context from you. You also already know what "good" looks like for such a task.
5. **Make Claude ask you questions before it starts.** Lau described this as the single most useful habit he has built.

For the fifth step, Lau suggests including this line as part of the prompt:

```
Before we begin, repeat my ask back to me so we're aligned, then ask me as many clarifying questions as you have.
```

The line makes two requests in order: Claude first restates the task, and then it asks its clarifying questions before any work begins.